**HIPAA status and covered endpoints for WAG**

Workload authorization grants (WAG) let a Claude Managed Agents agent use its own identity with an MCP server, and this beta feature is not eligible for HIPAA. The status is not particular to WAG: it applies to all Managed Agents sub-features. The data-handling terms for WAG cover three endpoints on the Claude API:

- `/v1/agents`
- `/v1/sessions`
- `/v1/environments`